Someone in a Claude Enterprise organization who wants to manage the permission sets that control member access goes to Organization settings > Roles. The person must be an Owner, a Primary Owner, or a member holding a custom role in which Identity & Access is set to "Can manage." The permission sets managed on that page are called custom roles, and they are available to Enterprise plan organizations.